**Q: A friend told me that building a Bubble app through Claude doesn't eat into my Bubble AI credits. Is that true, and is there a catch?**

Your friend is right. Bubble's listing in the Claude marketplace says that building through Claude doesn't use Bubble AI credits. There is one condition to keep in mind: the usage limits of your Claude plan may apply. As for the cost of trying it, the listing says "Getting started is free." Building through Claude here means using the Bubble MCP, the beta connection that lets Claude create an app in your Bubble account or connect to an existing one.